The Sales plugin is an optional part of setting up a renewal risk audit in Claude Cowork, the workflow that scores renewing accounts on usage, sentiment, and open executive commitments. It offers `/pipeline-review` and other account-health skills as a starting point. Where an admin manages plugins and has not yet made it available, the user skips the plugin step, because the audit prompt works without it.